**Am I right that the MLflow Skills plugin can look things up in the MLflow documentation and pull my metrics too, beyond tracing and evals?**

That's right, the MLflow Skills plugin for Claude Code does both. Asking "search MLflow docs for [topic]", with your subject in place of [topic], queries the official MLflow documentation. Asking "query my MLflow metrics" fetches aggregated performance data. These two prompts are available alongside the plugin's skills for instrumenting, tracing, evaluating and fixing AI agents. As with the rest of the plugin, MLflow 3.8+ is required.